# How to set network and connection options for Claude Desktop

Claude Desktop's managed configuration accepts each setting either as an MDM key (plist or registry) or as JSON in a local file or from a bootstrap URL. These steps cover the connection settings added in September 2026.

1. **Set the proxy.** Use `egressProxyUrl` for a proxy server URL or `egressProxyPacUrl` for a proxy auto-config (PAC) URL. Both strings arrived in v1.44121.1 (2026-09-02). Deliver them through device management or a local configuration file, since a bootstrap-served value is not applied.
2. **Set the stream idle timeout.** The integer key `inferenceStreamIdleTimeoutSec`, from the same release, is written as `inference.streamIdleTimeoutSec` in JSON.
3. **Turn on IPv6 in the workspace VM if you need it.** The boolean `coworkVmIpv6Enabled` shipped in v1.52386.0 (2026-09-10) and maps to `workspace.vmIpv6Enabled`.
4. **Configure SSH.** Both SSH keys are beta. `sshClientPath`, a string naming the SSH client program, came in v1.46388.1 (2026-09-04). `sshTransport`, which selects the SSH connection engine, followed in v1.52386.0 and takes `auto`, `system-openssh` or `builtin`. In JSON both live under `codeSurface`.

A local configuration file that combines these settings follows this shape:

```json
{
  "inference": {
    "streamIdleTimeoutSec": "<integer>"
  },
  "workspace": {
    "egressProxyPacUrl": "<string>",
    "vmIpv6Enabled": true
  },
  "codeSurface": {
    "sshClientPath": "<string>",
    "sshTransport": "system-openssh"
  }
}
```

Every key in this file had shipped by v1.52386.0.